**Do I need usage reports before I can cut my Claude API bill, or can I just read my code?**

Both routes work. A token profile, meaning a breakdown of where your tokens go, can be measured or estimated. Measure it with Anthropic's Usage and Cost Analytics API whenever your organization's access allows, because real numbers are preferred over estimates. If you can't get that access, fall back to reading the code that builds your requests. Whichever route you take, let the shape of your workload pick the optimizations. A catalog of available levers, such as prompt caching or batch processing, tells you what exists, but only the profile tells you which of them will pay off for your project.